Page three of a Security posture read must ask the Compliance API Activity Feed the same question as page one. The filters and `order` are repeated unchanged, and the window's lower bound, `created_at.gte`, keeps the UTC, URL-encoded value computed when the run started. Progress comes from the cursor. With `order=asc`, the next page of newer activities arrives when you send the previous page's `last_id` in the `after_id` parameter.